Regulated fee fields in the ACME Mobile demo are listed under `protected_fields` in the merchant agent's configuration. On the shopping agent's side, the configuration switches on `enable_disclosures` and leaves the `domain_rules` on account values at their default. Both configurations for this telecom example in the anthropics/commerce-agents repository are kept in one file, `api/agent_config.py`.